Preserved thinking across models depends on the specific pair of models involved in a switch. With Claude Fable 5.2 and Claude Mythos 5.2, some switches keep the conversation's reasoning and others drop it, and a drop raises no error. Going back to Claude Fable 5.1 is a switch of the second kind. Since the outcome varies, confirm how a given switch behaves before moving a conversation onto or off either 5.2 model.